**Q: I want to look over each person before they get into our Claude Enterprise organization. What's the best way to invite them?**

Share individual email invitations and skip the invite link. On Claude Team and Enterprise plans, the link generally bypasses the new member approval setting: people with an email on your allowed domains are added automatically.

Link joins can be held for an admin in just two cases. On some plans, university email addresses (such as .edu or .ac.uk) follow the approval setting, and all link requests wait once the organization hits its seat limit. Neither gives you a dependable review of every person. If a link is already circulating, disabling it stops link joins immediately.